A digital signage company shows Claude's maintenance tips on a fixed-size lobby screen, and its developer fears that letting Claude spend more will overflow the display. The setting in question is effort, which determines how many tokens Claude spends on a response. In Anthropic's three-run comparison on Claude Opus 5.5, the extra tokens at higher levels went to thinking and not to the text a user sees. The prompt asked for a recommendation in under 200 words, and because the prompt set the length, the visible reply stayed at about 400–480 tokens from `low` through `max`. Thinking meanwhile went from 14–16 tokens at `low` to 2,958–6,427 at `max`. The developer should state the length limit in the prompt, then try real requests at each level to confirm the fit, since results depend on the prompt and model.